A comic-book archive asks Claude to locate duplicate scans. A recursive listing returns one line for every page in the collection, and the follow-up request is rejected.

Command output from the Claude API's bash tool (`bash_20250124`) consumes tokens, and the API doesn't truncate tool results: it rejects an oversized request. The application should shorten large outputs itself to prevent token limit issues. In Python:

```python
def truncate_output(output, max_lines=100):
    lines = output.split("\n")
    if len(lines) > max_lines:
        truncated = "\n".join(lines[:max_lines])
        return f"{truncated}\n\n... Output truncated ({len(lines)} total lines) ..."
    return output
```

Output of up to `max_lines` lines, 100 by default, passes through unchanged. Anything longer is cut to its first `max_lines` lines, followed by a note giving the total line count. The archive calls this function on each command's output before placing the text in the `tool_result` block that goes back to Claude.